**Design note: planning an internal document assistant with Claude**

These notes record the reasoning for a retrieval augmented generation (RAG) assistant, a system that fetches company documents and passes them to Claude. They draw on the evaluation in the Claude Cookbook RAG guide, published July 2, 2024, and its statements about models belong to the Claude 3 era.

*Learning the API.* The team starts in the Claude Cookbooks, a set of interactive Jupyter notebooks that show API functionality in action. Their demonstrations of PDF uploads and embeddings match what this project needs.

*Retrieved material.* How much fetched text the model can draw on depends directly on its context window size. Bigger windows allow better use of retrieved information and lead to better performance, so window size is a selection criterion.

*Model selection.* No model is picked by default. The principle is to weigh latency against output quality for the specific use case, and Claude 3 Haiku appeared in one generated answer as an illustration. The team will decide separately for quick lookups and for detailed analysis.

*Legal documents.* Prompts that analyze contracts will give Claude a role, such as General Counsel, inside XML tags. The evaluation credited this added context with surfacing critical legal issues and risks that might otherwise go unnoticed.

*Prompt quality.* Each prompt goes through the Evaluation tool, which a generated answer at the time described as beta. It supports four activities: locating edge cases where a prompt underperforms, rating single results, confirming steady performance across varied inputs, and spotting patterns that suggest improvements. Its purpose is more robust, dependable AI applications.